**Case bucket Transcript files and Managed Agents sessions**

The Transcript file in a workspace's Case bucket, the bucket where Anthropic writes Safety Case files, is the fallback for finding a session's ID on Claude Platform. It's needed because some flagged messages from sessions on Anthropic's Claude Managed Agents service return a 404 error when read through the Safety Cases API (beta). If the read works, take the session's ID from `details.content`, locating it just as you would in a Transcript file.